Anthropic Human Review has one possible state in a workspace that uses Enterprise Frontier Safeguards (EFS, beta) on Claude Models on Google Cloud (Anthropic managed): off. The Claude Console turns it off at the moment you save or create the workspace with your bucket. Once that change takes effect, the small, specialized team at Anthropic that performs this review no longer looks at the workspace's new prompts and responses. Reviewing Safety Cases is then work for your own team.